**We set the gateway auth scheme to "sso" in Claude Desktop and now inference won't start for anyone. What replaced it?**

Use `inferenceCredentialKind: "interactive"`. Claude Desktop v1.40609.0 (2026-08-27) deprecated `inferenceGatewayAuthScheme: "sso"` in favor of that setting, so the fix involves a different key and not only a different value.

The `"sso"` value was accepted until October 7, 2026, 12:00 PM Pacific Time. After the cut-off it is reported as invalid. Unless another credential field in your configuration says how to sign in, the gateway connection is left with no credential and inference does not start, which matches what your users are seeing.